**How do I stop a prompt cache entry from expiring during idle time on Claude Fable 5.1?**

Send a keep-alive request. The technique applies to Claude Fable 5.2, Claude Fable 5.1, Claude Mythos 5.2 and Claude Mythos 5.1, where cache reads cost 0.025× base input price.

Leave `cache_control` at the default 5-minute TTL (time to live), `{"type": "ephemeral"}`. While the conversation is idle, re-send the previous request shortly before the entry would expire, with this value and streaming off:

```json
"max_tokens": 0
```

The request reads the cached prefix, which resets the entry's timer. You are billed only for a cheap cache read, with no output tokens. Time it from the start of the last request, since that is when the 5-minute clock began.